Quran.ai, a plugin in the Claude marketplace for questions about the Quran, includes a Mushaf reader. Mushaf is the term for the written copy of the Quran. The plugin's listing describes this reader as interactive and AI-powered, and mentions it together with responses grounded in verified Arabic Quran text, translations and authentic tafsir (Quranic commentary).